The data and safety monitoring board (DSMB) described in the Section 10.6 guidance of Anthropic's clinical-trial-protocol skill has 3-7 independent experts (clinical, biostatistician, ethicist) and operates under a formal charter. It meets quarterly, semi-annually or annually, a choice the template leaves to be filled in. Closed sessions use unblinded data and open sessions use blinded data. The board reviews unblinded safety and efficacy data, assesses benefit-risk, evaluates stopping rules, and recommends whether to continue, modify or terminate the study.